Marta edits wedding videos and has connected Claude to a local server that processes her footage. She wants the server to work with her project folders, and she wants Claude to know where those folders are so that she can stop explaining her drive layout in every chat.

The Model Context Protocol (MCP) covers both needs with roots. A root is a file or folder on the local machine that an MCP server is granted access to. Roots act as a permission system that tells the server which files it may use, and they also give Claude the context it needs to find files. If Marta's projects folder is granted as a root, Claude has a defined place to look for her clips. The MCP SDK does not enforce root restrictions automatically, so the server's developer has to implement the access check.